**How long does Anthropic take to process "Waiting for verification"? I told a fellow admin to keep an eye on it while I'm out.**

That status needs a click from you, so watching it won't finish the link. On the **Linked accounts** page of Anthropic's Verification Portal, **Waiting for verification** means that the cloud account isn't linked yet. Open the account and click **Continue verification**.

Your colleague also has nothing to watch. Until verification succeeds, the attempt is saved only in your browser, and other admins see that AWS account, Google Cloud project, or Azure subscription as not linked. Continue from the browser where you began before you head out.